Someone reviewing a Claude app's eval through the claude-api skill's lite report gets a link to each trace file and opens artifact paths by hand, since that report renders no artifacts. The full viewer displays the same artifacts itself through prebuilt rendering for input PDFs and images, computer-use screenshots, generated HTML/SVG/plots and model-written files. Both situations depend on one path convention: the path is relative to the flow root, the eval's `.claude/hillclimb/<flow>/` directory. The attachment field holding that path is `ref`.

```json
{"kind":"html","ref":"baseline/out/case_3.html"}
```